**Working Group review and the public queue in SEP-3398**

SEP-3398, the Model Context Protocol (MCP) Release Cycle Updates proposal accepted on 2026-10-14, relies on two mechanisms to manage limited review capacity. Working Group review brings domain feedback and prototypes into a proposal before it takes up Core Maintainer agenda time. A public SEP review queue then makes visible which proposals are prioritized and which have been deferred.